Cataloguing a museum's photo archive takes an agent dozens of requests in one conversation. The developer plans to begin at low effort, then raise it and add a lookup tool once harder items appear. Both changes break the prompt cache, so their timing affects the bill.

Anthropic's August 2026 triage-agent test on Claude Sonnet 5 with the 5-minute cache compared three moments for the same pair of changes, a switch from low to default effort plus one added tool:

- On the first request after the first compaction, the step that summarizes a long context: $0.75 per session.
- On the request that triggered that compaction: $0.92.
- Mid-session, at requests 12 and 17: $0.95.

The cheapest timing held both changes until the compaction had happened and applied them together on the next request. Each arm ran five sessions, except the $0.92 arm, which ran six.